An Anthropic lawyer who receives marketing content for formal review gets it with a set of pre-flagged issues attached, and the submission has been triaged so that it reaches the right lawyer. Those flags come from an earlier step in which the marketer checked the draft with Claude through the legal team's Marketing Material Self-Review Tool.